**Extra model requests under the `auto` policy**

The `auto` permission policy in Claude Managed Agents on Amazon Bedrock (beta) lets a tool call run without approval, wait for approval, or be denied. While a toolset is under `auto`, Claude Managed Agents can send extra model requests to evaluate a tool call. AWS bills the service, and the Charges section of AWS's guide to Claude Managed Agents explains how it charges for these requests: https://docs.aws.amazon.com/bedrock/latest/userguide/claude-managed-agents-bedrock.html